To print which kind of error a Claude API request hit, such as `"overloaded_error"`, wrap the call in `try` and catch `APIStatusException` from the Anthropic PHP SDK. The string sits in `value` under the exception's `type` property, reached with the nullsafe operator as `$e->type?->value`.

```php
try {
    $client->messages->create(
        model: 'claude-opus-5-6',
        maxTokens: 16000,
        messages: [['role' => 'user', 'content' => 'Solve: 27 * 453']],
    );
} catch (\Anthropic\Core\Exceptions\APIStatusException $e) {
    echo $e->type?->value;
}
```